**Briefing: who runs the SNOMED CT Terminology connector and what it does with data**

**Subject.** The SNOMED CT Terminology connector is listed on the Claude marketplace. It lets Claude search, validate and expand concepts in SNOMED CT, a clinical terminology, and it does so by providing direct access through SNOMED International's terminology server.

**Responsible party.** SNOMED International built the connector and maintains it. That organization is also the owner of SNOMED CT, so the connector and the terminology come from the same body.

**Effect on terminology data.** The connector has 15 tools and all of them are read-only. According to its marketplace listing, "the connector never modifies terminology data." The read-only rule applies to the tools with `snomed_` and `snowstorm_` prefixes and equally to the four others: `fhir_metadata`, `list_terminologies`, `server_capabilities` and `server_health`.

**Architecture.** The connector runs as a stateless proxy to the configured Snowstorm instance. A proxy stands between the requester and the system that answers, and here the system behind it is that Snowstorm instance.

**What is kept between requests.** Stateless, in this case, has a specific meaning in the listing: the connector holds no query content or personal data between requests. The statement describes the connector itself and names two categories of data, the content of queries and personal data.